**Q: So I'm curious about my advanced kids. In math worksheets from Anthropic's `k12-lesson-differentiation` skill, do they get their own early-finisher task and their own reflection question, or is something else different for them?**

Those two parts stay the same for everyone. In the skill's math worksheets (GitHub repository anthropics/k12-teacher-skills), the "If you finish early" block comes from `from_shared: anchor_activity`, and the Reflect question comes from `from_shared: reflect_prompt`. Both are identical on the below, at and above tiers.

Material meant for one tier is a tier-only add-on, and it appears as its own headed section. The Above tier's "Go further" extension is the skill's example. In the worksheet outline, such add-ons come after the problems and before "If you finish early."